Every month, an engineering manager at a travel startup posts a poll asking who has been using Claude Code. Half the team ignores it, so the numbers he reports upward are guesses. Meanwhile, the site reliability engineer at the next desk would like to watch Claude Code activity with monitoring tooling.

Two Claude Code guides address tracking use across an organization, and both appear in the Reference list on Claude Academy's "Set up and govern Claude Code" page. "Team usage analytics" is the one that matches the manager's question about how the team uses Claude Code. "Monitoring with OpenTelemetry" is the one for the reliability engineer, since it covers monitoring Claude Code with OpenTelemetry. Each of them can open the matching guide from https://academy.claude.com/products/code/setup.